**Which file do I need for Zoom's Video SDK in Unity, and what's inside it?**

The Unity versioning and compatibility reference in the `video-sdk` skill of the Zoom plugin lists the wrapper package as `unity-zoom-video-sdk-0.0.2-beta.zip`. That plugin is a partner-built Claude plugin for planning, building and debugging Zoom integrations, kept in the anthropics/knowledge-work-plugins repository. According to the reference, the zip contains `ZoomVideoSDK.unitypackage`, which is the wrapper bundle itself. The file name carries the wrapper's release, `0.0.2-beta`, and the reference notes that this number is independent of the native Android, iOS and macOS SDK version streams.